Content capture and agent failure detection are both part of instrumenting a GenAI or LLM application with OpenTelemetry for Honeycomb. A developer using the Honeycomb plugin for Claude who asks to "add tracing to LLM calls" or to "instrument my GenAI app" is using the trigger phrases of the skill that covers this work: `otel-genai-instrumentation`.